# Post-incident review: a merge gate that misread marketplace validation reports

**Background.** A platform team at a Claude Enterprise organization gated merges to its plugin marketplace repository on the Plugins API validation report, which previews what a synchronization would do. Content scanning was on. The review found four faulty assumptions.

**Every failure was blamed on the author.** The gate rejected a merge on `marketplace_host_timeout`, which is a transient code. The same request might succeed later for it and for `marketplace_host_rate_limited`, `marketplace_host_server_error`, `marketplace_host_unreachable`, `marketplace_repo_access_denied`, `marketplace_sync_transient_fetch_budget_exhausted` and `marketplace_validate_network_error`. `marketplace_validate_deadline_exceeded` usually belongs in that group as well. The gate now retries these.

**Unknown codes crashed the job.** New codes can be added, so the gate now falls back on location. In `manifest_error_code`, the content could not be validated. On a `plugin_errors` entry, the plugin would be skipped. On a warning, validation saw no reason to skip it. The job also prints `error`, which joins all of a plugin's messages, because `error_code` covers only the first problem.

**A clean report was announced as a release.** Validation runs only the checks that a synchronization starts with and performs no content scan. An update contained files that the scan could not check. The synchronization found the problem and skipped the update, and the served version stayed the same. A plugin new to the marketplace would have been stored, then withheld from members by a scan ending `errored`.

**A missing warning was read as clearance.** The report had no `marketplace_sync_plugin_not_scannable` warning. That warning is merely validation's estimate that files are too repetitive for the scan. A scan can end `errored` without it, and organizations that do not scan plugins still receive it.